**Telling cited claims apart from connecting text**

Not every piece of a cited answer has evidence attached. When citations are turned on in the Claude API, the reply arrives split into multiple `text` blocks, and only those stating something drawn from a document include a `citations` array. Opening lines, blank-line separators like `"\n\n"` and remarks without a citation appear as text blocks lacking citations. Code that walks the response's `content` list should therefore check each block first, as in this Python SDK loop over a `response` returned by `client.messages.create`:

```python
for content in response.content:
    if hasattr(content, "citations") and content.citations:
        for citation in content.citations:
            print(citation.cited_text)
```